**Checklist: preparing for a traffic spike on Claude in Microsoft Foundry**

Work through these items before a product launch or any event that will multiply the calls sent to a Claude deployment in Microsoft Foundry.

1. **Confirm the retry path.** Once an application goes over its rate limit, Foundry answers `429 Too Many Requests`. The application needs retry logic with exponential backoff, meaning each new attempt waits longer than the one before it. Exercise that path before the launch date.

2. **Search the codebase for `anthropic-ratelimit-`.** Foundry leaves Anthropic's standard rate limit headers out of its responses, so any logic that paces requests from them has nothing to read. These nine are absent:
   - `anthropic-ratelimit-tokens-limit`
   - `anthropic-ratelimit-tokens-remaining`
   - `anthropic-ratelimit-tokens-reset`
   - `anthropic-ratelimit-input-tokens-limit`
   - `anthropic-ratelimit-input-tokens-remaining`
   - `anthropic-ratelimit-input-tokens-reset`
   - `anthropic-ratelimit-output-tokens-limit`
   - `anthropic-ratelimit-output-tokens-remaining`
   - `anthropic-ratelimit-output-tokens-reset`

3. **Move rate limit tracking to Azure.** Azure's monitoring tools are where rate limiting is managed on Foundry. Azure Monitor follows API usage, latency, and error rates, and those three measures are the ones to have on screen during the spike.

4. **Prepare for questions about individual calls.** Azure Log Analytics queries and analyzes request/response logs. Make sure someone on duty knows how to use it.

5. **Decide whether the current limit is enough.** If projected volume is above it, consider asking for a higher rate limit. That request goes through the Azure portal or Azure support.